Turning on async tools in Claude Managed Agents is done in the request that creates the session. In Go, the enabled state is expressed by picking a union variant and supplying a pointer to an empty struct, next to the agent and environment references:

```go
session, err := client.Beta.Sessions.New(ctx, anthropic.BetaSessionNewParams{
    Agent:         anthropic.BetaSessionNewParamsAgentUnion{OfString: anthropic.String(agent.ID)},
    EnvironmentID: environment.ID,
    AsyncTools: anthropic.BetaManagedAgentsSessionAsyncToolsParamsUnion{
        OfEnabled: &anthropic.BetaManagedAgentsSessionAsyncToolsEnabledParams{},
    },
})
```

The variant chosen is `OfEnabled`, and the session parameter that receives it in the beta Go API is `AsyncTools`.